Ten help-center articles and one customer question: which article answers it best? Getting that list back in order of relevance is the job of a reranker, a type of model Voyage AI by MongoDB offers in addition to its embedding models. Pass the question as the query, along with the articles, to `rerank()`. For most applications the recommended model, and the most accurate, is `rerank-3`.